After jumping into a background Claude Code session by its ID, Nadia typed `/exit` and expected her shell prompt. She landed on the list of all her background sessions instead.

This is intended behavior since Claude Code v2.1.198. The command she used attaches the terminal to one background session's full conversation:

```bash
claude attach <id>
```

In v2.1.198, `←` and `/exit` inside `claude attach <id>` began returning to agent view instead of exiting to the shell. Agent view is the research-preview screen, also opened with `claude agents`, that shows what each background session is doing. The key that returned to the shell from an attached session was `Ctrl+Z`, so that is what Nadia presses when she wants her prompt back. Shortcuts may change while the feature is in preview.